A quality engineer writes up nonconformances most weeks and wants a single running page that collects them. In the Claude for Manufacturing plugin, that page is the Quality dashboard, published to the Claude artifact store under the fixed title `<Site>: Quality Register`. Her Fairview site would see `Fairview: Quality Register`. Two skills publish it: `ncr-writeup` and `root-cause-capa`. A third skill, `inspection-to-capa`, also results in a publish, because it runs those two. The dashboard stores `ncrs` records, one per NCR (nonconformance write-up), in the format defined by `contracts/quality-register-record.md`. Each record is keyed as `<site>_<ncr_ref>`, for example `Fairview_NCR-2026-0141`. The `morning-plant-pulse` skill publishes the separate Operations dashboard and is not listed as a publisher of this one.